Flowcharts, mindmaps and timelines are among the structured diagrams that can be produced from Mermaid syntax through one entry in the Claude marketplace. That entry is Goodnotes, and the claim that it generates these diagrams comes from its own listing, which also names a `generate_mermaid_diagram` tool among the three it provides.